Choosing between two dated versions of Claude's web search tool for a ski-conditions app, a developer wants to know what the newer one adds and why a colleague's comparison table marks its data retention differently.

The difference is dynamic filtering. In the `_20260209` and later versions of the Claude API's web search and web fetch tools, code execution runs internally to apply filters to the search results. That internal code step is also the reason for the mark in the table: because dynamic filtering depends on code execution, these versions are not eligible for Zero Data Retention (ZDR) by default. The basic versions, `web_search_20250305` and `web_fetch_20250910`, are ZDR-eligible. The newer search tool with its default behavior is declared like this:

```json
{
  "type": "web_search_20260209",
  "name": "web_search"
}
```

Adding `"allowed_callers": ["direct"]` to that definition disables dynamic filtering, which makes the tool usable with ZDR.